Financial analysis in Claude, covering work such as Excel financial models, scenario frameworks, trading comparables and discounted cash flow valuation, is the purpose of one plugin in the Claude marketplace. According to its listing, the plugin's skills are powered by Daloopa's institutional-grade data. The plugin is named Daloopa, and its marketplace address is claude.com/marketplace/plugins/daloopa.